An hour before doors open, a comedy club's booking tool cannot retrieve the running order that its agent saved as plain text. The request listing the session's files keeps returning an error from the endpoint.

Claude Managed Agents (beta) allows a fallback when Files API filtering by `scope_id` is unavailable, whether through an endpoint error or an older SDK (before `@anthropic-ai/sdk` 0.88.0 or Python `anthropic` 0.92.0). The developer sends a follow-up `user.message` asking the agent to `read` each file under `/mnt/session/outputs/` and return the contents. The file bodies stream back as `agent.message` text, which the tool can save.

Two limits apply. The method works for text files only, so the running order comes through but a poster image would not. It also costs output tokens. It serves to unblock tonight's show, and the Files API listing and download remain the primary path.